**What the recommended memory export prompt covers**

Anthropic's recommended export prompt, used in another AI service before a Claude memory import, asks that service to preserve the user's words verbatim where possible. It names these categories: instructions about how to respond (tone, format, style, "always do X," "never do Y"); personal details (name, location, job, family, interests); projects, goals and recurring topics; tools, languages and frameworks; preferences and corrections to the service's behavior; and any other stored context. It adds, "Do not summarize, group, or omit any entries." After the code block, the service is asked to confirm whether the set is complete.